**Q: If my first fallback entry overrides a field and gets refused, does the second entry inherit that override? I'm using the Claude SDK refusal middleware.**

It doesn't. The beta client-side refusal fallback middleware builds every retry from your original request plus exactly one entry from the fallback list, so entries never accumulate. The merge follows three rules:

- A field that has a value in the entry replaces the request's value.
- A field set to `null` in the entry is removed from the retry.
- A field the entry omits keeps the request's value.

For `output_config`, those rules apply to each subfield separately. As an example, if the first entry sets `speed` to `null` and the second leaves `speed` out, a non-streaming second retry carries your original `speed` again. Repeat any override on every entry that needs it.